A bucket in the customer's cloud account is mandatory for encrypted Sealed Safety Data, for readable Transcripts, and for the Safety Cases that the customer's team reviews when the Enterprise Frontier Safeguards (EFS) beta runs on Claude Models on Google Cloud (Anthropic managed). This differs from Claude Platform, where EFS leaves customer-owned storage optional for Transcripts and Safety Cases.